The owner of a growing company feels that decisions take too long and get made with too little certainty. While browsing businesses that build on Claude, he looks for one that speaks to decision-making rather than coding or security. Triple Whale is the entry that matches. Anthropic's Powered by Claude directory, a curated list of businesses that use Claude, places it under Business intelligence, its only category. The listing describes Triple Whale as "the agent-powered intelligence platform for faster, more confident decisions across your business." That single sentence is the whole description, and it is the listing's wording. It gives the owner two points to weigh: the platform is powered by agents, and its stated scope is the entire business.